When an organization wants to archive an external OIDC identity provider that it registered as a federation issuer, the Claude API call is a POST to a path ending in `/archive`:

```
POST /v1/organizations/federation_issuers/{federation_issuer_id}/archive
```

This operation is named Archive Federation Issuer. It needs an `org:admin` OAuth access token, and it fails with HTTP 400 while a live federation rule still references the issuer.